"The continued output makes no sense, and nothing threw an error." That note sits in the bug tracker of a company that generates assembly instructions for flat-pack furniture with `claude-opus-5-5`. Its requests enable Resumable Messages, the Claude Platform beta (header `resumption-2026-10-08`) that resumes an unfinished turn with a token.

The developer first rules out the known cases. A 400 error would carry a `resumption_` code in `error.details.error_code`, and each code has its own fix. Text that shows up twice would point to stream deltas marked `replayed: true`. Neither matches here.

For a response that is simply unexpected, the debugging step is to report it: the developer sends the request ID of that response to support. Logging the request ID of every request in a turn lets the team find the right one when a strange manual turns up.